**Glossary: the workspace vocabulary of Claude Models on Google Cloud (Anthropic managed)**

Claude Models on Google Cloud (Anthropic managed) is the Claude API, operated by Anthropic and reached through a Google Cloud project. These five terms come up whenever workspaces are discussed.

**Anthropic organization.** Setup creates one for the Google Cloud project. At that point it contains exactly one workspace.

**Default Workspace.** This is the workspace that setup creates. It is the only one that can't be renamed or archived. Additional workspaces are made in the Claude Console at **Settings > Workspaces**, and any of those can be renamed or archived on that same page.

**Workspace ID.** Every workspace has an identifier of its own that begins with `wrkspc_`, such as `wrkspc_01AbCdEf23GhIj`. You look it up at **Settings > Workspaces**. Among the three predefined IAM roles, only `roles/claude.admin` opens the Claude Console, so a developer who can't get in should ask a colleague who can to pass the ID along.

**Workspace resource.** Files, skills, batches and Claude Managed Agents sessions are examples. Ownership follows the request: a resource belongs to whichever workspace's ID was set when the request was made.

**IAM role.** This is a Google Cloud permission set granted on the project. Since the grant sits at project level, it reaches every workspace in the project. A workspace therefore groups resources but doesn't keep one project member away from another member's workspace.

The workspace ID also feeds the SDK client, `AnthropicGoogleCloud`, which is in beta. The client combines that ID with the project and location to build the base URL, and it resolves your Google credentials.